**Is `NOT WIRED` from the thinking probe just a warning? I'd like to go ahead and replay my 20 captured conversations anyway.**

Treat it as a stop. `drop_block_probe.py` prints `NOT WIRED` and exits with code 1 when its self-test edits the first user message, replays a thinking block, and gets no drop back. On a preserved-thinking model such as Claude Fable 5.2, that edit should produce a `thinking_dropped` entry, so its absence shows the check isn't running for the request.

Any number from your 20 conversations would then be meaningless, and you'd still pay for the replays. Look for a wrong model id, a platform without the controls, a missing header, a misspelled field, or a gateway dropping data. Resume only after the self-test passes.